**Finding documents that undercut an account or would matter in litigation**

Threats, discriminatory terms, talk of protected characteristics or activities, and financial irregularities that fit the allegation pattern all count as litigation-sensitive language, and any of them causes a document to be surfaced during investigation review. So does wording that clashes with something a person has already said on the record; in that case Claude is told to name the exact contradiction and point to the conflicting log entry. The two rules are pull criteria 6 and 5 of the internal-investigation skill, found in the employment-legal plugin of Anthropic's claude-for-legal repository.